Three regional offices of a translation agency each run a self-hosted Claude Managed Agents server, and each office's model proxy checks callers differently. One hands out a fixed key, one wants tokens that expire quickly, and one trusts the Azure identity of the host. The developer wants one setting to express the difference.

That setting is `inference.credentials.supplier` (`CMA_INFERENCE__CREDENTIALS__SUPPLIER`). It says where the model gateway's credential comes from, applies only with `inference.provider: gateway`, is required there, and has no default. Its values match the three offices:

- `env`: one long-lived key.
- `oauth_exchange`: short-lived tokens.
- `azure`: Microsoft Entra ID tokens issued to the server's own Azure identity.

Each value brings a companion requirement. `env` needs `inference.credentials.env.var`, `azure` needs `inference.credentials.azure.scope`, and `oauth_exchange` needs `inference.credentials.assertion.url` and `inference.credentials.assertion.auth.type`. The credential itself never goes in the settings file.